**`issuer_url` is compared byte for byte**

`issuer_url` is the value registered for a federation issuer in Claude Platform's Workload Identity Federation. During a token exchange, the `iss` claim of the submitted JWT has to equal it exactly. The comparison covers every byte, so the scheme, the port and a trailing slash all count. One differing character fails verification, and the caller receives a `401` `authentication_error`. Decoding the JWT and placing its `iss` next to the registered value exposes the difference.